Anthropic's "Building Effective AI Agents" guide gives different advice for short and long timelines. Under time-to-market pressure, it recommends starting with single agents and planning an evolution path, because a single agent can be deployed in weeks while multi-agent systems take months to get right. For a long-term, multi-year strategic initiative, it advises designing for modular evolution: the first single agent is built with interfaces that support adding more agents later, and user experiences stay consistent while the backend architecture is able to change as requirements grow.